**Q: Which message helpers can I leave alone when upgrading the Claude Go SDK to v2 and the Java SDK to v3?**

`MessageParam` became a union with one type per role in both SDKs, but the common helpers work as they did.

Go v2 keeps `NewUserMessage`, `NewAssistantMessage` and `NewBetaUserMessage`, plus the `ToParam` methods of `Message` and `BetaMessage`. `NewBetaSystemMessage` is not on this list, since it now takes `BetaSystemMessageParamContentUnion` blocks.

Java v3 keeps `addUserMessage`, `addAssistantMessage` and `addSystemMessage` when you pass a `String`; `addMessage` when you pass a `Message` or a `MessageParam`; `Message.toParam()`; and `role()` for reading. The Java builder methods that take a list of blocks, such as `addUserMessageOfBlockParams`, did get new names.